Seven or eight hours of coding sessions after a regular workday was the schedule Kostiantyn Vlasenko was keeping when Anthropic profiled him on May 1, 2026. The work followed a roadmap written with Claude's help. At that point he was adding two things, voice-guided practices and motion exercises, to the upcoming release of his stress management app, Respiro.